**What does my storage backend need to support so Claude can send files to my connector and fetch files from it?**

It depends on the direction. For uploads, where a tool on your MCP server receives a user's file from Claude, the storage has to take the entire file in a single `PUT` or `POST` request. Storage that needs a file split over several requests doesn't meet that requirement.

For downloads, where your tool returns a file to Claude, the storage has to serve the file in response to a `GET` request, and should serve byte ranges if it's able to. Separately, Anthropic must approve the hosts that store your connector's files. Claude's file transfers use the experimental `io.modelcontextprotocol/files` extension.